**Verified Ultra account here. What does a Fable reset do for my five-hour window?**

Nothing, because verified Ultra accounts in Claude have no five-hour limit to refill. A Fable limit reset, offered for the Claude Fable 5.2 launch, has two possible effects. It restores weekly-limit usage spent on Fable 5.2, Fable 5.1, and Fable 5, and it refills the five-hour window on accounts that have one. On a verified Ultra account only the first effect applies, so the reset changes your weekly limit usage alone. The Fable share comes back, and weekly usage spent on other Claude models remains as it was.